# Decision guide: selecting a Claude Code output style from where you work

An output style controls Claude's role, tone, and response format for a Claude Code session. You can select one with the `/output-style` command, a menu, or a settings file. The best route depends on where you're working.

| Where you are | What to use |
| :- | :- |
| Terminal, and you know the style's name | `/output-style <style>`, for example `/output-style concise` |
| Terminal, and you want to see the options | `/output-style` with no argument, which lists the styles and marks the current one |
| Terminal, and you prefer a menu | `/config`, then **Output style** |
| VS Code extension | Type `/` to open the command menu, then choose **Output styles** |
| Desktop app | The `outputStyle` field in a settings file |
| Non-interactive mode or an Agent SDK session | The `/output-style` command |
| Mobile app or web via Remote Control | The `/output-style` command |

Several routes carry conditions:

- **VS Code:** the menu lists custom styles too, and it needs Claude Code v2.1.257 or later.
- **Non-interactive mode, Agent SDK, and Remote Control:** run Claude Code v2.1.269 or later. Through Remote Control, only built-in styles can be listed and selected.
- **Desktop app:** `/config` opens **Settings > Code** or **Settings > Claude Code** instead of a menu, so edit a file such as `.claude/settings.local.json`.

The command, the terminal menu, and the VS Code menu all record your choice in the same place: `.claude/settings.local.json`, at the local project level.